**`webinarInviteLinksCreate`, `getWebinarSipDialingWithPasscode` and `getTrackingSources`**

`webinarInviteLinksCreate` creates a webinar's invite links, `getWebinarSipDialingWithPasscode` gets a webinar SIP URI with passcode, and `getTrackingSources` gets webinar tracking sources. All three are Zoom Meetings API operations on a single webinar. Despite the "get" in its name, the SIP operation is a POST. The Zoom plugin in Anthropic's knowledge-work-plugins repository gives these paths.

```
POST /webinars/{webinarId}/invite_links      webinarInviteLinksCreate
POST /webinars/{webinarId}/sip_dialing       getWebinarSipDialingWithPasscode
GET  /webinars/{webinarId}/tracking_sources  getTrackingSources
```